Claude Meetings is an Anthropic product introduced in beta on November 12, 2026. It lets Claude join a video call as a visible participant, follow the conversation and start on work while the meeting is still going. Anthropic summarized it as "Add Claude to your video call and get the work started while you talk."